**Briefing: human approval in the supplier-caused flag**

*Context.* The supplier-caused flag is the only cross-area handoff in the claude-for-manufacturing plugin. It carries a quality finding from `root-cause-capa` to the sourcing skill `supplier-quote-request` in Chain 5, the path from a supplier-caused escape to an alternate source. Its contract places approval inside the payload.

*The fields, under rule 8.*

| Field | Type | Behavior |
|---|---|---|
| `approved_by` | string or null | Required to act |
| `approved_at` | timestamp with zone or null | Required to act |
| `approval_state` | enum: `draft`, `approved`, `rejected` | Required |

`approved_by` records the human owner who confirmed the determination.

*What the state controls.* The whole payload depends on `approval_state`. Only `approved` starts a sourcing action, whereas `draft` marks a finding awaiting review. Receiving a flag tells the consumer nothing about approval, and `supplier-quote-request` must never infer it from the flag's existence.

*When approval is lacking.* Any state other than `approved` makes `supplier-quote-request` block. It reports the flag as an unapproved finding and names who needs to own it. Three other conditions also block: an absent `part_revision`, since the revision check cannot clear; an absent `supplier_id`, since there is no determination without a named supplier; and `evidence_against` absent as a field, since that shows the producer did not follow its own ranking discipline.

*Place in the sequence.* The gate check comes first among four ordered actions on receipt, and without an `approved` state there is no outbound package. Next the skill verifies the revision against the ERP item master, where a mismatch is a hard stop. It then flags single-source risk and finally notes requalification lead time.